**Persistent workflow: the original operation survives an input request**

The persistent workflow in Model Context Protocol proposal SEP-2322 (Multi Round-Trip Requests, created 2026-02-03) runs on Tasks and keeps the originally requested operation, such as a tool call, alive while the server asks for more information. Once the client supplies the needed input, the server resumes processing. The proposal gives three reasons: Tasks are likely longer running, they have state associated with them, and they are likely more costly to compute. SEP-2322 records the design as accepted at Final status, so any later protocol change is found in the current MCP specification.